**Two hooks compared: `tool.check` and `settings.read` in Claude Code mods**

Claude Code mods respond to events through hooks, and one claude.com changelog entry, listed under the Plugins feature, extended what hooks can do for two different events. The two changes give a mod control over different things: one over individual tool calls, the other over settings.

**`tool.check` concerns tool calls.** The entry's main announcement is that a mod can now tell when a tool reports its call as read-only, so its hook can let such calls through and ask a person about the rest. The mod's answer can also restrict who approves an ask, meaning a request for approval. If the answer carries `decider: "person"`, approval can come only from the permission dialog or from a host's callback. The condition to remember is what happens where nobody can be asked: the call is refused, with the mod's reason.

**`settings.read` concerns configuration.** A hook on this event now receives each settings layer and is able to rewrite the merged settings that result from those layers. The use the changelog names is organizational: a managed mod can turn an organization's setting into a ceiling.

**Choosing between them.** A mod author who needs a person to approve particular tool calls works in `tool.check` and answers with `decider: "person"`. An author whose goal is to make an organization's setting an upper limit uses a managed mod with a `settings.read` hook that rewrites the merged settings.